Lines like "If in doubt, use [tool]" made sense when earlier Claude models called tools too rarely. On Claude Opus 4.6 they cause excessive tool use and should be removed. The same model does better with a conditional instruction, "Use [tool] when it would enhance your understanding of the problem," than with the sweeping "Default to using [tool]." Prompt edits come first. Should the aggressive behavior persist after them, the remaining control is the Claude API's `effort` parameter, set to a lower level.